*My dashboard needs to link each firing of a Claude Managed Agents schedule to the session it produced. Do I have to match timestamps, and are hand-triggered runs tracked too?*

Timestamp matching isn't needed. Whenever a scheduled deployment attempts a trigger, whether its cron schedule fired or someone ran it manually, the platform writes a `deployment_run` record with an ID beginning `drun_`.

The record carries one of two things. An attempt that created a session has that session's `session_id`, which is your link. An attempt that failed has an `error.type`, such as `agent_archived_error`. Your dashboard should handle both cases, because not every run has a session behind it. Read the records with `GET /v1/deployment_runs?deployment_id=...`, a beta endpoint requiring `anthropic-beta: managed-agents-2026-04-01`.